**My Node script fires off a lot of Zoom API requests. How does the Zoom plugin for Claude suggest throttling them on my side?**

The meeting-automation guide in the partner-built Zoom plugin for Claude implements client-side rate limiting with the JavaScript `bottleneck` library. It creates a limiter with two options. The first, `minTime: 100`, caps traffic at 10 requests per second, as the guide's code comment notes. The second, `maxConcurrent`, is set to 5. That cap of 10 per second equals the limit the guide lists for Heavy API calls on Zoom's Pro plan.

```javascript
const Bottleneck = require('bottleneck');

const limiter = new Bottleneck({
  minTime: 100,  // 10 requests per second max
  maxConcurrent: 5
});
```